Withholding an answer that the verifier rejects twice, capping a batch of tool calls, counting subagent tokens against the budget, and requiring a write gate whenever a tool writes are all behaviors of the reference loop in Anthropic's single agent loop kit (anthropics/single-agent-loop-kit). The kit's README gives a caveat for all four: they were changes made after the two runs of the example on a real model, and they were checked offline only.